# Decision guide: programmatic access or manual credentials for an MCP tunnel

The tunnel stack is the software that runs in your network for an MCP tunnel on Claude Platform (research preview). It needs a tunnel token and certificates, and there are two ways to provide them.

**Programmatic access is the recommended choice.** It is built on Workload Identity Federation. The stack mints short-lived API tokens from your identity provider, retrieves the tunnel token through the Tunnels API, and creates and registers a CA certificate automatically. It fits when you have, or can set up, the following:

- Permission to manage federation rules.
- An OIDC issuer registered for the provider that your stack presents tokens from, for example a Kubernetes cluster, AWS IAM, Google Cloud or GitHub Actions. Issuers are added on the **Issuers** tab of the Workload identity page in the Claude Console.
- A federation rule carrying the `workspace:manage_tunnels` scope, which you can pick or create inline while creating the tunnel.

In this mode the CA and the server certificate are generated locally. Anthropic receives only the CA's public certificate, and the private key stays in your environment. Protecting the private keys and renewing the server certificate before expiry remain your jobs.

**The manual route is fully supported** and fits when those prerequisites are out of reach. You reveal the tunnel token with the eye icon beside **Token** on the tunnel's detail page and handle it as a secret. You generate a CA certificate and register it on the tunnel yourself. Then you hand the token and your server certificate to the stack as secrets. The Helm guide and the Docker Compose guide each cover this under a tab named **Without programmatic access**.